**We're only swapping the workspace's safety data bucket. The Case bucket stays put, so open Safety Cases shouldn't care, I think?**

The caution covers both buckets. Under Enterprise Frontier Safeguards (beta), changing or removing either a workspace's safety data bucket or its Case bucket too early means Anthropic might not read your response file, the JSON that reports what your team found. Work in this order:

1. Respond to every open Safety Case for that workspace.
2. Wait until each one closes, shown by `status.type` set to `closed` in its Safety Case file.
3. Change or remove the bucket.

Anthropic checks `review-responses/` on a schedule, so allow a day between writing the last response and seeing the case close.